**My prompts for Claude are a rambling mess, honestly. A coworker said the Claude Academy developer course has a part on writing better ones. What does it actually teach?**

Your coworker means "Prompt engineering techniques", a module of the Claude Academy course "Building with the Claude API". It begins with a lesson titled Prompt engineering and then gives one lesson each to four techniques: being clear and direct, being specific, structuring with XML tags, and providing examples. The module sits straight after Prompt evaluation in the course outline, and it ends with a quiz on prompt engineering techniques.